The enduring principle for the Test (CI) stage, set out by Anthropic Deputy CISO Jason Clinton on July 21, 2026, is that automated reviews are a different type of risk that is controlled differently, through multiple gates and agents with separate context windows. Humans stay in the loop, but they may be at different places in the lifecycle depending on the nature of the codebase. When continuous integration does break at Anthropic, Claude Tag acts as the first responder for CI/CD failures.